**Sending session events from Ruby: the exact method name**

Ruby code that needs to send an event to a Claude API session, for instance from within an OpenTelemetry span so that the call joins an existing trace, uses a method under the Anthropic Ruby SDK's beta namespace. Watch the spelling of the last segment: it is `send_`, with a trailing underscore. Written in full on an `Anthropic::Client`, the path is `client.beta.sessions.events.send_`.